**How to configure Claude Sonnet 5.5 for agentic coding**

These steps apply to Claude Sonnet 5.5 on the Messages API, where `output_config.effort` controls how many tokens the model spends on a response.

1. **Pick a starting level.** The Claude API default for Claude Sonnet 5.5 is `high`, and all five levels are available: `low`, `medium`, `high`, `xhigh` and `max`. Agentic coding and multistep tool use should begin at `medium` when the task is well specified, and move to `high` when it is harder or longer.

2. **Measure again if you come from Claude Sonnet 5.** The calibration changed, so a level with the same name yields a different amount of thinking. Run a fresh effort sweep, meaning a test of several levels on your evals, and do not reuse the old value. Adopt `xhigh` or `max` only if those evals show better quality.

3. **Size the output limit.** Thinking tokens count toward `max_tokens` even when the thinking content is not returned. For agentic coding, use the model's maximum of 128,000 and stream the response.

```json
{
  "model": "claude-sonnet-5-5",
  "max_tokens": 128000,
  "output_config": {"effort": "medium"}
}
```

The fragment shows only the model, limit and effort fields of the request.

4. **Plan for level changes.** On supported platforms, Claude Sonnet 5.5 accepts a per-message `output_config` that changes effort partway through a conversation and keeps the prompt cache intact. This needs adaptive thinking, the default mode. With `thinking: {"type": "between_tools"}`, the setting for responding without thinking first, a per-message effort at a different level fails with a 400 error.